A junior lawyer has just reported a batch of progress on her company's plan to hire in a new country. She needs to be sure the changes were saved, and her manager will ask how much is left and what comes next.

The final step of the `expansion-update` skill in Anthropic's employment-legal plugin (claude-for-legal repository) covers both needs. Claude is told to write the updated expansion tracker, the YAML file that records the project's items, and then confirm in this format:

```
Tracker updated — [N] items closed, [N] still open.
Next priority: [top open item].
```

The confirmation reports how many items were closed, how many remain open, and the top open item as the next priority. It comes after the updates have been applied, newly unblocked items have been flagged as actionable, and overdue items have been called out.